**Exercise with solutions: the life of a scheduled deployment (Claude Managed Agents, beta)**

An engineer runs a price-monitoring agent through a scheduled deployment and later retires it. Answer each question before reading the solution.

**1. The team wants a $5 cap. What value belongs in `max_list_cost.amount`?**
The string `"500"`. The field takes a whole number of US cents written as a string, so `"5"` would mean five cents and `"125"` would mean $1.25. The spelling is `maxListCost.amount` in Java and PHP and `MaxListCost.Amount` in C# and Go.

**2. The deployment starts four sessions. What does the $5 cover?**
Each session receives the same $5 cap, priced at public list prices, because a deployment budget is applied to every session that the deployment starts.

**3. The engineer pauses the deployment. Can anything still run?**
Yes. Pausing blocks only new scheduled runs. Manual runs remain allowed, and sessions already running continue.

**4. Would archiving the deployment or the agent halt those sessions?**
No. Archiving the deployment ends its schedule permanently but leaves running sessions alone, and archiving the agent does not stop them either.

**5. The sessions are now `idle`, and the team wants to review what the agent did. Archive or delete?**
Archive them. An archived session keeps its history and accepts no new events. Deletion cannot be reversed and removes the record, the events and the sandbox, so it should wait until nobody needs the history.